A `[PENDING]` marker, as opposed to `[PLACEHOLDER]`, identifies a field still unanswered because the user paused setup. It appears in a partial configuration saved at `~/.claude/plugins/config/claude-for-legal/employment-legal/CLAUDE.md`. The file opens with a comment recording the stopping point and the command to continue, `<!-- SETUP PAUSED AT: [section name] — run /employment-legal:cold-start-interview to resume -->`. Claude is told to save paused progress in this form by the employment-legal plugin's cold-start-interview skill, from the anthropics/claude-for-legal repository.